The founder of a young biotech startup has several ways to judge whether choosing a research direction went well, and he wants to know which one counts most. The scientific-problem-selection skill in Anthropic's bio-research plugin, a framework for picking research problems, gives a single answer: it marks "time well-spent" as the ultimate measure. That item sits within a list of expected outcomes grouped into three horizons. The immediate horizon, after completing the workflow, includes a clear project vision and contingency plans. The 6-month horizon includes faster decisions and productive adversity handling. The 2-year horizon includes published results or strong progress, avoided dead-end projects, and time well-spent itself. The emphasis matches the skill's observation that scientists typically spend days choosing a problem and years solving it.